A market-research agent gathers competitor prices through dozens of tool calls and writes a report at the end. Since its move from Claude Sonnet 5.5 to Claude Sonnet 5.6, figures collected early in the run are sometimes missing from the final report.

The agent has context editing turned on. This beta feature of Claude Platform can clear old tool results out of a conversation. Before that clearing happens, Claude Sonnet 5.5 receives a warning. Claude Sonnet 5.6 receives none, and the difference can affect an application without any API error to flag it.

If the agent saved its figures only when the warning arrived, nothing prompts that save on Claude Sonnet 5.6. The developer should check that the agent, running on Claude Sonnet 5.6, saves each tool result it will need later in time, before context editing removes it.